Yusuf does the books for a small architecture practice on Claude Team. He has been keeping a spreadsheet to guess how much developer balance the practice holds and when each part lapses, and he has searched claude.ai without finding what he wanted.

The place to look is the Billing page in the Claude Console, at platform.claude.com/spending/billing. All credits appear there with their amount and expiry date, including the monthly API credits that come with Max, Ultra, and Team plans and go to the linked Console organization.

The expiry date matters because unused monthly credits don't roll over and expire at the end of each billing cycle. Yusuf can read the amount and date from that page and tell the practice's developer how long the current credits remain usable.